While reviewing a freshly generated deployment file for Claude in Office, Tomasz, a systems engineer at a shipping company, notices that the address inside it is split in two. The region setting appears as an ordinary query parameter, but the client secret sits after a `#`. He wonders whether the file is broken.

It is working as designed. In Claude Office add-in manifests built by `build-manifest.mjs`, from the claude-for-msft-365-install plugin, the config is appended to the taskpane URL in two places. Sensitive settings go after `#`: `gateway_token`, `azure_api_key`, `google_client_secret`, `otlp_headers`, `inference_headers` and `mcp_servers`. All other settings, such as `gcp_region`, are query parameters.

Tomasz also has older manifests deployed for other departments. Manifests built with earlier versions should be regenerated and redeployed, so he rebuilds those as well.